**"Summarize the last N turns and drop the rest"**

This client-side scheme counts as simple compaction under the Claude API's preserved-thinking check, which on models such as Claude Fable 5.1 and Claude Opus 5.5 verifies replayed thinking blocks against the conversation that produced them. Simple compaction means restarting from one plain user-message summary plus the new user turn. Whether the summary covers the whole conversation or just its last N turns makes no difference to the classification. The condition is that nothing older than the summary is replayed verbatim.